Before narrowly scoped access to MCP tools is approved, a reviewer can check whether the tools actually behave as read-only, what downstream effects they have, whether their results are sensitive and whether accounts are isolated. Automations.app provides a skill for that check, `mcp-read-only-tool-review`, in its Claude marketplace plugin MCP Connections - Automations.app.